Faster research and decision-making cycles that in turn drive higher-quality execution, an effect the team called a "flywheel," were what one fintech company set out to build with AI. Its method was to rethink its core workflows. The company was CRED, which serves over 15 million users across India, and its team gave this explanation in the customer story that Anthropic published about CRED's use of Claude.